# Worked example: moving budget between campaigns

Suppose an operator at ACME, the fictional company in anthropics/commerce-agents, asks the merchant agent to put more money behind a seasonal push that is running alongside two acquisition campaigns. The repository's marketing-campaigns skill prescribes how Claude is to handle the request.

**Where the money comes from.** The operator has said nothing about raising the total, so the total is treated as fixed. A recommendation to add to the seasonal push therefore names the campaign that receives less. The recommendation rests on a measured difference in return and is phrased as an expectation.

**Which figures can support the move.** One of the acquisition campaigns has been live only briefly and has spent little. Under the skill, a short window or thin spend is reported as too early to read or to reallocate on. Claude gives the date on which that campaign becomes worth reading, using the campaign's dates and the local time it was given.

**How the change is staged.** The move goes through `stage_campaign`, the tool that also stages drafts and copy changes. Since the campaigns already exist, their ids must be ones returned by `get_campaign_performance`.

**What the change contains.** Only the request is staged. A budget move brings no new copy with it, just as a copy refresh brings no budget change. The same principle means a draft the operator asked for is staged even if a running campaign overlaps its audience, with the overlap noted in Claude's text.

**If the amount meets the guardrail.** The deployment has a campaign budget cap. The alternative to offer is the same send at the cap.